# Reference: SDK names for Claude Managed Agents on Amazon Bedrock, by language

Claude Managed Agents is in beta on Amazon Bedrock. Anthropic's other guides to the feature describe the Claude API, and the two platforms don't match everywhere. Resource names on the SDK client are one place to check when you port an example. On Amazon Bedrock, the names below take precedence over any different names in those guides.

The SDK supports three resources on this platform: agents, sessions and memory stores.

| Language | Agents | Sessions | Memory stores |
| --- | --- | --- | --- |
| Python | `client.beta.agents` | `client.beta.sessions` | `client.beta.memory_stores` |
| TypeScript | `client.beta.agents` | `client.beta.sessions` | `client.beta.memoryStores` |
| C# | `client.Beta.Agents` | `client.Beta.Sessions` | `client.Beta.MemoryStores` |
| PHP | `$client->beta->agents` | `$client->beta->sessions` | `$client->beta->memoryStores` |
| Go | `client.Beta.Bedrock.Agents` | `client.Beta.Bedrock.Sessions` | `client.Beta.Bedrock.MemoryStores` |
| Java | `client.beta().bedrock().agents()` | `client.beta().bedrock().sessions()` | `client.beta().bedrock().memoryStores()` |

Go and Java place an extra Bedrock level between the beta namespace and the resource. Python, TypeScript, C# and PHP expose the resources directly under the beta namespace.

Each resource also has Bedrock-specific parameter types, and reading a type tells you which fields a request takes. The type for creating an agent is `BedrockAgentCreateParams`, with these forms in three of the languages:

- C#: `Anthropic.Models.Beta.Bedrock.Agents.BedrockAgentCreateParams`
- Go: `anthropic.BetaBedrockAgentNewParams`
- Java: `com.anthropic.models.beta.bedrock.agents.BedrockAgentCreateParams`

Note two irregularities. Go's type name uses `New` where the others use `Create`. C# has `Bedrock` in the namespace of its parameter type, even though its client path `client.Beta.Agents` leaves that word out.